**Raw data capture and injection samples for the Zoom Video SDK on Windows**

VSDK_getRawVideo, VSDK_getRawAudio and VSDK_getRawShare are the raw data capture samples among Zoom's official Video SDK applications for Windows. They turn remote video into YUV420 frames, session audio into PCM samples, and screen share into YUV420 frames, respectively. VSDK_sendRawVideo, VSDK_sendRawAudio and VSDK_sendRawShare are the injection samples: the first feeds YUV420 frames to a virtual camera, the second feeds PCM samples to a virtual mic, and the third feeds YUV420 frames to a screen share. The Zoom plugin for Claude groups them this way.